Several scientists at Ingrid's company have asked for Claude to be able to look up bioactive compounds and their targets. Ingrid is the owner of the company's Claude organization, so the request lands with her.

What they want is the ChEMBL connector, which gives Claude access to EMBL-EBI's ChEMBL database of drug-like molecules, biological targets, and activity measurements. On Claude Team and Enterprise plans, an organization owner adds it as follows:

1. Navigate to Admin settings > Connectors.
2. Click "Browse connectors".
3. Click "ChEMBL".
4. Click "Add to your team".

These steps are for organization owners. Individual Claude users follow a separate path: they open Settings > Connectors, find "ChEMBL", and click "Connect". Ingrid can pass those instructions on to the scientists.